**Q: What wakes the agent up in a Claude Managed Agents session with async tools? Only a finished tool call?**

No, three things end the wait. With async tools (beta), the agent calls its tools through short scripts that run on Anthropic's servers, and it waits until one of these happens:

1. A script gives output.
2. A script ends.
3. A message arrives.

At that point the agent has three options: respond, start more scripts, or go back to waiting. For example, if you send a question while a script is still waiting on a slow deploy, the agent can answer you and then wait again for that script.